An events producer wants the words spoken in her Zoom panels to appear as text with as little delay as possible. Her developer is deciding whether to collect the audio and transcribe it afterward or send it along as people talk. The Zoom plugin's Linux transcription bot guide allows for both real-time and post-meeting transcription, but it recommends streaming audio in real time for the best transcription latency, meaning the shortest wait for text. In the guide's example, each time the Zoom Meeting SDK delivers mixed audio to `onMixedAudioRawDataReceived`, the bot forwards that buffer right away:

```cpp
transcription_client.send_audio(buffer, buffer_len, sample_rate, channels);
```

The example client base64-encodes the PCM audio and sends it over a WebSocket to AssemblyAI at `wss://api.assemblyai.com/v2/realtime/ws?sample_rate=32000`. The developer chooses this streaming design.